The agent that Leila built for her nonprofit starts each run knowing nothing about the organization. It does not know the programs, the staff size or how the board likes things described, and she wants that background to be there from the first message.

A `CLAUDE.md` file solves this for an agent built with the Claude Agent SDK. As the Claude Cookbook tutorial "The chief of staff agent" (September 12, 2025) describes it, the file serves as persistent memory and instructions. When it is present in the project directory, Claude Code automatically reads it and incorporates its context as the agent is initialized. Leila writes the background into `CLAUDE.md`, and in the Python SDK she points `cwd` in `ClaudeAgentOptions` at that directory and passes `setting_sources=["project"]`. The file gives context and guidance; it does not forbid the agent from reading more detailed data files.